**Do I really need a separate support matrix for every cloud offering?**

*Documenting `budget_tokens` support for our internal wiki is getting tedious. Can any of the clouds be grouped?*

Five can share one row, because their extended thinking support is identical:

1. Amazon Bedrock (bedrock-runtime)
2. Claude Platform on AWS
3. Claude Models on Google Cloud (Anthropic managed)
4. Claude Models on Google Cloud (Google managed)
5. Microsoft Foundry (hosted on Anthropic)

On each, the Messages API accepts a thinking budget with Claude Opus 4.5 and Claude Haiku 4.5 (available) and with Claude Opus 4.6 and Claude Sonnet 4.6 (deprecated). A second row covers the other Amazon Bedrock offering and Azure-hosted Foundry, which list Claude Haiku 4.5 alone. The Claude API takes a third. Flag on the wiki that extended thinking is a legacy feature, with adaptive thinking as its recommended alternative.